**Memo to finance: what our Claude Opus 5 usage costs and which levers change it**

Claude API prices are quoted per million tokens (MTok), separately for input and output. Our model, the legacy Claude Opus 5, has a base price of $5 for input and $25 for output.

*Lever one: the Batch API.* Requests sent this way are 50% off, on input and output alike. For Claude Opus 5 that works out to $2.50 and $12.50 per MTok.

*Lever two: prompt caching.* Storing a prompt costs more than sending it normally: a 5-minute cache write is $6.25 / MTok and a 1-hour cache write is $10 / MTok on Claude Opus 5. Reading it back costs $0.50 / MTok, one tenth of base input. Please do not carry that tenth over to other models. Reads are 5% of base input on Claude Opus 5.6, Opus 5.5, Sonnet 5.6 and Sonnet 5.5, and 2.5% on Claude Fable 5.2, Mythos 5.2, Fable 5.1 and Mythos 5.1.

*Lever three: the model.* The current lineup is priced as follows.

| Model | Input / output per MTok |
| :-- | :-- |
| Claude Fable 5.2 | $8 / $40 |
| Claude Opus 5.6 | $4 / $20 |
| Claude Sonnet 5.6 | $2 / $10 |
| Claude Haiku 5.5 | From $0.10 / $0.50 |

Each of the four matches Claude Opus 5's 1M context window and 128K max output.

Anthropic suggests that Claude Opus 5 users consider migrating to Claude Opus 5.6, the current Opus model. Its base rates are a fifth lower than ours, and its reliable knowledge cutoff is Oct 2026 rather than May 2026.